A library system's catalog chatbot is being retired, and its maintainer plans to delete the cloud bucket that Claude has been writing to, revoke access and reassign the workspaces in one afternoon, in any order.

The order matters. The bucket belongs to customer-owned storage, the part of Enterprise Frontier Safeguards (EFS, in beta) that keeps a workspace's Sealed Safety Data in your own cloud account. On Google Cloud, doing the steps out of sequence can lose data:

1. Take every workspace off the bucket, in the Claude Console or through the Admin API. Respond to each workspace's open Safety Cases and wait until they close before doing so.
2. Send test requests with no sensitive data and list the bucket until no new objects arrive.
3. Stop any pipeline from applying the Terraform setup file, wait for the Anthropic account team to confirm that Anthropic has stopped using the bucket, then remove only Anthropic's grants.